# Handling one cause of failure with Claude SDK error codes

An HTTP status describes a broad class of failure. Several unrelated mistakes can all yield a 400, and the launch of Claude Fable 5.2 and Claude Mythos 5.2 on November 9, 2026 illustrates this. Of the four changes from Claude Fable 5.1 that Anthropic flagged as able to break code, three returned a 400 error: a failed prefix check while `prefix_mismatch_behavior` was unset, use of the earlier `computer_20251124` tool anywhere but Amazon Bedrock, and an unsupported advisor. In that last case, one of the two models acted as executor for the advisor tool, and the advisor was something other than Claude Fable 5.2 or Claude Mythos 5.2. A handler that reads only the status sees these three as identical.

Anthropic added error codes to its SDK on November 4, 2026 so that developers could handle a single cause of an error without parsing the response body. From that release, each API error carried three things from the API: its error code, its message, and its details.

How code selects an error depended on the language. Each error code received its own exception class, so a program could catch that class alone. Go was the exception: there, each error code was a constant. In every language, using error codes required updating to the latest version of the SDK.

Error codes help only when an error exists. The fourth breaking change raised none: on a switch from Claude Fable 5.2 or Claude Mythos 5.2 to another model, the API dropped their thinking blocks silently, leaving nothing for an exception handler to catch.